The dbt plugin in the Claude marketplace includes a set of project-discovery tools whose names refer to lineage, sources, macros, exposures and seeds. The plugin lets users discover and manage dbt projects directly from Claude, and its listing shows these seven tool names:

```
get_lineage
get_all_sources
get_all_macros
get_macro_details
get_exposures
get_exposure_details
get_seed_details
```